**Directory limits are not isolation**

Restricting which folders an agent's file tools can touch leaves its shell commands unrestricted on a self-hosted worker for Claude Managed Agents (beta). The path policy covers `read`, `write`, `edit`, `glob` and `grep`, while anything executed with the `bash` tool falls outside it. Treat the policy as a guardrail, because it is not a sandbox. In the Python, TypeScript and Go SDKs, that policy comes from the `allowed_roots` and `read_only_roots` options (camelCase in TypeScript, `AllowedRoots` and `ReadOnlyRoots` in Go) of the tool execution context, `AgentToolContext`.